**Scheduled tasks in Claude Code on the web when a model is turned off**

Claude Code on the web changed, with Claude Code 2.1.352, how it handles a scheduled task whose model the organization has turned off. Taking a Sonnet task as the example, the task now usually runs on the newest Sonnet that is allowed. It does so instead of switching to Opus.